**Q: So my little booking assistant only ever needs to look up events and add new ones. Must I hunt down and disable every other tool on the calendar MCP server?**

No. Turn the whole set off in one line, then enable the two you want. This pattern is called an allowlist, and in Claude's MCP connector (beta, Messages API) it goes in the `mcp_toolset` object in your `tools` array:

```json
{
  "type": "mcp_toolset",
  "mcp_server_name": "google-calendar-mcp",
  "default_config": {"enabled": false},
  "configs": {
    "search_events": {"enabled": true},
    "create_event": {"enabled": true}
  }
}
```

`default_config` disables every tool in the set, and the entries in `configs` take precedence for `search_events` and `create_event`. Keep the `default_config` line, because tools are enabled by default and without it the others stay on.